Avoiding both a rejected request and a full cache miss takes a single entry in `tools` that is not deferred. A developer who defers everything on the Claude API gets a 400 by default. The way around that 400 is to include a `tool_addition` block in `messages` along with the beta header for defining tools by value, and the bill for it is one full cache miss on the first tool so defined. The recommended setup under `inline-tools-2026-09-15` therefore leaves at least one tool non-deferred, and a tool search tool qualifies.